**Do I have to specify the API endpoint for the C# client?**

*Reviewing a pull request that uses the Anthropic C# SDK. The author never sets a URL. Where do requests go, and do the credential settings have defaults too?*

Requests go to the default base URL. `BaseUrl` on `AnthropicClient` defaults to `"https://api.anthropic.com"`, and you can change it through the property or through the `ANTHROPIC_BASE_URL` environment variable. The two credential properties have no default value.

| Property | Environment variable | Default |
| --- | --- | --- |
| `BaseUrl` | `ANTHROPIC_BASE_URL` | `"https://api.anthropic.com"` |
| `ApiKey` | `ANTHROPIC_API_KEY` | None |
| `AuthToken` | `ANTHROPIC_AUTH_TOKEN` | None |

Leaving the URL out of the pull request is therefore fine when the standard Claude API address is the one you want.